**Subtitles and on-screen text for UGC ads: which Automations.app skill?**

Use `ugc-caption-overlays`, part of the UGC Video Ads Skills - Automations.app plugin in the Claude marketplace. It writes caption and text-overlay plans for user-generated content (UGC) video ads. The listing names four things that those plans include: readable subtitles, accessibility, disclosure visibility and synchronized proof. What you receive is a written plan for the captions and overlays. The plugin as a whole is instruction-only and has no built-in media generation, so applying the text to the video itself is done outside it.